**Claude Code and Cowork through Amazon Bedrock or Google Cloud's Agent Platform**

Claude Code accessed through Amazon Bedrock or Google Cloud's Agent Platform uses the organization's cloud credentials, so it follows the cloud environment's retention setting. To use covered models (Mythos-class models and other models Anthropic designates for 30-day retention), retention must be enabled in that cloud environment, and retained data stays in the provider's environment. The same applies to Cowork accessed through either of these two platforms.